The write-spec skill in Anthropic's product-management plugin sets out a workflow of five steps for producing a product requirements document (PRD). Step 1 is to understand the feature. Step 2 is to gather context from the user, and step 3 is to pull context from connected tools. Step 4 generates the PRD, and step 5 is to review and iterate on it.